**Three ways that Google Cloud support arrives in an Anthropic SDK**

Eight languages have a client for Claude Models on Google Cloud (Anthropic managed), and the client is in beta in all of them. Its job is to resolve Google credentials and to assemble the base URL from the project, location, and workspace ID. The install commands follow three patterns.

**An option on the main package.** Python uses the `google_cloud` extra and names the client `AnthropicGoogleCloud`. Rust uses the `google-cloud` feature for `google_cloud::Client` and also adds `tokio`.

```bash
pip install -U "anthropic[google_cloud]"

cargo add anthropic --features google-cloud
cargo add tokio --features macros,rt-multi-thread
```

**A package named for Google Cloud.** TypeScript gets `AnthropicGoogleCloud`, C# gets `AnthropicGoogleCloudClient`, and Go gets `googlecloud.NewClient()` from these commands, in that order:

```bash
npm install @anthropic-ai/google-cloud-sdk
dotnet add package Anthropic.GoogleCloud
go get github.com/anthropics/anthropic-sdk-go/v2/googlecloud
```

Java belongs here too, with one difference. `GoogleCloudBackend` calls for `com.anthropic:anthropic-java-google-cloud:3.27.0` alongside the core `com.anthropic:anthropic-java:3.27.0`, with both declared in Gradle or Maven.

**The Anthropic SDK plus a Google auth package.** PHP and Ruby install two packages in one command. The PHP client is `Anthropic\GoogleCloud\Client`, and the Ruby client is `Anthropic::GoogleCloudClient`.

```bash
composer require anthropic-ai/sdk google/auth
gem install anthropic googleauth
```

The Google auth package is spelled `google/auth` for Composer and `googleauth` as a gem.